**Which OAuth scopes does a Zoom Team Chat app usually need?**

The team-chat skill in the partner-built Zoom plugin for Claude, kept in the anthropics/knowledge-work-plugins GitHub repository, has a scopes reference that names two common scopes for the Zoom Team Chat API:

- `chat_message:write`
- `chat_channel:read`

A scope is a permission that a user grants to an app. The reference introduces the pair with the words "Common scopes include", so these two are examples of frequently used scopes and are not presented as the complete set for the Team Chat API. The Zoom plugin also offers a `/setup-zoom-oauth` workflow for choosing the auth model, scopes and redirect flow for a Zoom app.